# Decision Guide: What to Do With Each Session on Your Claude Account

Claude's session management shows all the devices and browsers where your account is currently logged in and lets you act on each one. It serves three purposes: seeing every device and location with a login, spotting unfamiliar sessions that might indicate unauthorized access, and revoking access by terminating suspicious sessions. Use the situations below to choose an action from the Active sessions list under Settings > Account.

| Situation | Action |
|---|---|
| The location is one you don't recognize | Terminate the session right away and consider changing your password. |
| The device is one you don't use | Terminate the session right away and consider changing your password. |
| The device is yours, but you no longer use it | Terminate the session remotely to log that device out. |
| You want to leave the device in front of you | Log out of the session marked Current, or use the main menu. |

**Logging out of the current device.** Find the entry marked Current, click the three-dot menu (⋮), select "Log out," and confirm. The result is identical to logging out from the main menu, so neither route is stronger than the other.

**Where termination is not enough.** Ending a session logs the device out of your Claude account but leaves Claude Code logged in. An Apple Watch also signs in again by itself when it is near your iPhone. If either is what you want to sign out, terminating a session in this list will not achieve it.